A car-wash franchise wants a new workspace on Claude Platform on AWS for its loyalty-message writer, encrypted with the same AWS key as its other projects. The key won't attach, and the developer isn't sure what to edit.

With customer-managed encryption keys (CMEK), the key policy has to cover the workspace, and the fix depends on how the policy is written.

**The policy lists workspaces.** Add this workspace to each list. A workspace that doesn't exist yet can't be listed, so selecting the key during creation fails. Create the workspace without the key, then add it to the key policy.

**The policy doesn't list workspaces.** Check that the `aws:SourceArn` condition matches this workspace's ARN. If it doesn't match, correct it. Don't remove the condition.